**`on()` and `$.audio.speak` in Claude Code mods**

`on()`, which mods in Claude Code call to add a hook, could be called from any hook as of version 2.1.359, released January 5, 2027. As a result, a mod can add a hook only once it is needed. The same release touched a second mod API, `$.audio.speak`, by adding Windows support to it.